**Where to begin when adding a feature with the Zoom Video SDK for Web**

Any feature built on the Zoom Video SDK for Web follows the same five steps, according to the Zoom plugin's video-sdk/web skill. An app first creates the client and initializes the SDK, then joins the session, obtains the stream, and finally uses features while listening to events. The skill, which sits under partner-built/zoom-plugin in Anthropic's knowledge-work-plugins repository on GitHub, treats this sequence as universal. It marks one guide "START HERE!" for feature work and calls it the master document: the SDK Architecture Pattern, stored at `concepts/sdk-architecture-pattern.md`.